**Letting users choose between a cloud provider and Claude Enterprise**

Users can keep both ways of working in Claude Desktop. Provider settings remain in force whenever someone works with the cloud provider, and the two modes share some folders on the computer. The setup retains the provider keys and `deploymentOrganizationUuid` alongside `importThirdPartyHistoryIntoOrgUUID` in one `HKEY_LOCAL_MACHINE` policy or configuration profile, since Claude on Windows reads a single policy location. `deploymentMode` is left unset or set to `any`, and neither the policy, the profile, nor a bootstrap server sets `disableDeploymentModeChooser`. The welcome screen then shows **Or sign in with Claude.ai**.